**Q: I'm new to plugins. If I mess up my hooks file, does Claude Code tell me? And how do I see which hooks actually made it in?**

Claude Code validates hooks when it starts, according to the hook-development skill in the plugin-dev plugin. The result depends on the kind of mistake:

- Invalid JSON in hooks.json causes a loading failure.
- Missing scripts cause warnings.
- Syntax errors are reported in debug mode, which you enable by starting with `claude --debug`.

To see what was loaded, use the `/hooks` command. It lets you review the hooks loaded in the current session.